**Compliance API, user preferences: saved instructions show up for most people in my export but not everyone. Bug in my code?**

Possibly not. On January 5, 2027, the user preferences endpoint of Anthropic's Compliance API began withholding the saved instructions of some members. The endpoint was in beta when that change was reported. A gap for certain members can therefore come from the endpoint itself rather than from your export logic. The change concerned some members, not all of them, so write your integration on the assumption that saved instructions may be returned for one member and withheld for the next, and keep the endpoint's beta status at that time in mind.